**Delete Skill with curl on the Claude API**

The beta Delete Skill endpoint is called on the Claude API at `api.anthropic.com`. The curl command below uses `-X DELETE`, takes the skill's ID from `$SKILL_ID`, sets the `anthropic-version` header to `2026-10-21`, and sends the API key in `$ANTHROPIC_API_KEY` as a bearer token in the `Authorization` header.

```bash
curl https://api.anthropic.com/v1/skills/$SKILL_ID \
    -X DELETE \
    -H 'anthropic-version: 2026-10-21' \
    -H "Authorization: Bearer $ANTHROPIC_API_KEY"
```